Who manages the offering, Google or Anthropic, settles which dependency a Java project adds for Claude Models on Google Cloud. A team on the Anthropic managed offering installs `com.anthropic:anthropic-java-google-cloud` and uses its backend class, `GoogleCloudBackend`, which the Anthropic Java SDK offers in beta. A team on the Google managed offering installs `com.anthropic:anthropic-java-vertex` and works with `VertexBackend`.

```kotlin
implementation("com.anthropic:anthropic-java:3.27.0")

// Anthropic managed (beta): GoogleCloudBackend
implementation("com.anthropic:anthropic-java-google-cloud:3.27.0")

// or Google managed: VertexBackend
implementation("com.anthropic:anthropic-java-vertex:3.27.0")
```